**The three steps of GitHub access for a Claude project**

Setting up GitHub access for Claude Code Projects, which are in public beta on Pro, Max, Ultra, Team, and Enterprise plans, takes three steps:

1. Connect your GitHub account. A first visit to claude.ai/code walks you through this; otherwise, use one of the GitHub authentication options.
2. Install the Claude GitHub App from github.com/apps/claude and grant it the repositories that the project will use.
3. Authorize SSO for any GitHub organization that enforces it.

A project is one ongoing conversation in which Claude starts a thread for each task.